**Briefing: what did and did not improve Claude's click accuracy**

Anthropic's May 13, 2026 guide to computer and browser use with the Claude 4.6 family (Opus 4.6, Sonnet 4.6, Haiku 4.5) and Claude Opus 4.7 reports three popular techniques that gave no consistent uplift on internal evaluations, with the caveat that results may vary by situation.

- **Tiling.** Splitting a screenshot into quadrants or regions and sending them separately did not improve click accuracy.
- **Coordinate grids.** Overlaying a visual grid to help locate targets produced no reliable gains.
- **Resize algorithm.** PIL LANCZOS, sips and other common algorithms produced identical results.

**What Anthropic recommends.** Ordering the message content as text block, then image block, tells the model what to look for while it processes the screenshot and improves accuracy:

```python
content = [
    {"type": "text", "text": "Click on the Submit button"},
    {"type": "image", "source": {"type": "base64", "media_type": "image/png", "data": screenshot_b64}},
]
```

Broadly poor accuracy likely points to image size: screenshots above API limits, 4K+ captures with extreme compression ratios, or a resolution too low to keep critical detail. The fix is to pre-downscale every screenshot to fit the limits, with 1280x720 as a baseline. If that loses too much, the "max API fit" approach computes the largest resolution within the limits that preserves the aspect ratio.

**When behavior stays unpredictable.** Log the full transcripts and draw the predicted clicks over the original screenshots to learn what the model is seeing and deciding. Some failures have nothing to do with aim. Certain dropdown menus may invoke system-level UI that the browser viewport doesn't capture, which leaves the menu invisible to the model. There, JavaScript execution, keyboard navigation or direct document object model (DOM) manipulation should replace clicking.